**Can the MCP Inspector put my server under load, or is it only for poking at single requests?**

It can do both. The MCP Inspector (npm package `@modelcontextprotocol/inspector`) is the reference developer tool for testing and debugging Model Context Protocol servers, and load testing is one of its features. It covers two kinds of load: concurrent load and sustained load. So once you have checked individual calls by hand, you can stay in the same tool and test how the server behaves under pressure. The Inspector needs no installation and runs through `npx` on Node.js 22.23.4+, 24.22.1+, or 26.12.1+:

```bash
npx @modelcontextprotocol/inspector node path/to/server/index.js
```

That command opens the web client against a local stdio server.